**Q: I use Cowork rather than Claude Code. I think I can get the Apollo plugin just by clicking a link, no commands needed. Is that right?**

Yes. In Cowork, the Apollo plugin for prospecting and lead enrichment with Apollo.io installs in one step through this link:

```
https://claude.ai/desktop/customize/plugins/new?marketplace=apolloio/apollo-mcp-plugin&plugin=apollo
```

The link names the marketplace `apolloio/apollo-mcp-plugin` and the plugin `apollo`. One thing remains once the install finishes: restart Cowork so that the Apollo MCP server, which powers the plugin, starts correctly. You then still need to authenticate with your Apollo account, which starts with running `/mcp`.